Claude structured outputs, the feature that takes a JSON schema for Claude's output, have stable status on every platform that supports them. Those platforms are the Claude API, Amazon Bedrock, Amazon Bedrock (bedrock-runtime), Claude Platform on AWS, Claude Models on Google Cloud (Anthropic managed), Claude Models on Google Cloud (Google managed), and Microsoft Foundry.